A data analyst asks Claude Code to run a Python script that saves its charts to an unrelated folder outside the project, and he wants to know where such a command is actually permitted to save files.

The answer comes from Claude Code's Bash sandboxing, in which the operating system limits where Claude's shell commands can write. Before any sandbox settings change, a sandboxed command can write to the working directories, a temporary folder at `$TMPDIR`, and some other folders.

He can have the script save charts inside the project, and use `$TMPDIR` for scratch files. If the outside folder is really needed, he can grant write access with `--add-dir` or with `filesystem.allowWrite` in his user settings. Even inside working directories, writes to some configuration files, such as `.git/config` and `.mcp.json`, can fail.